Suppose a user pastes a link to an online report and asks Claude about what it says today. The answer has to come from the live document, read in full. On Claude Platform, that job belongs to the web fetch tool, which pulls in the whole content of the webpages and PDF files that a conversation points to. Its status is stable, and supported models such as `claude-sonnet-5-6` and `claude-opus-5-6` can use it.